**Prompt cache invalidators in the Claude API: causes and symptom**

Prompt cache invalidators are request details that change the prefix without being noticed. Caching is a prefix match, so any byte change invalidates everything after it. Known causes include `Date.now()` in the system prompt, a UUID in the system prompt, non-deterministic key ordering, and a tool set that varies between requests. The sign is a read counter that remains zero over repeated requests meant to share an identical prefix:

```typescript
console.log(response.usage.cache_read_input_tokens); // stays 0
```